**Why does the new code still have the old bugs?**

An engineering manager, Hannah, reads through a freshly ported codebase and finds comments flagging defects that nobody fixed. She asks whether the team was careless, and how she can learn what work remains.

In Anthropic's Claude Code Migration Kit, that state is the expected starting point of the post-parity burndown prompt, `prompts/06-post-parity.md`. The prompt states its premise in one sentence: "The port shipped bug-for-bug; the markers are everything it deferred." Bug-for-bug means that the new code carries over the defects of the old code along with its correct behavior.

Three markers hold the deferred work:

```
BUG(port)
TODO(port)
PERF(port)
```

On that premise, the list Hannah wants is the set of these markers in the ported code. The prompt has Claude collect all of them, and it runs only after the Step 6 done-gate has been passed.